# Choosing a delivery mode in the MCP Events extension

The Events extension to the Model Context Protocol (SEP-3415, created 2026-10-05, status Final) lets a client subscribe to things that happen in an upstream system, such as a Slack message or a PagerDuty incident. A server advertises delivery modes per event type. This guide follows the design as accepted. The current MCP specification is authoritative for any later changes.

**Choose poll (`events/poll`, request/response) when infrastructure is minimal.** Poll is the floor. It suits stateless and serverless servers that make no outbound HTTP calls and hold no long-lived connections, and clients behind NAT with no public endpoint. The drawback is latency, which is bounded by the polling interval.

**Choose push (`events/stream`, a long-lived request) when a stream can stay open.** Stdio servers, local agents and HTTP clients able to hold a stream get low latency this way. The server has to keep one connection for every subscription, which rules out scale-to-zero and connection-capped deployments.

**Choose webhook (`events/subscribe`, with an `https` callback URL) when latency matters but no connection can be held.** The server must be able to send outbound HTTP requests, and the client, or a proxy acting on its behalf, must expose an endpoint that the server can reach.

Each of three constraints eliminates one option:

| Constraint | Mode to drop |
| - | - |
| The server is serverless | Push, which it cannot do |
| The client is behind NAT | Webhook, which it cannot receive |
| The client is sensitive to battery or cost | Poll, which it should not use |

Because every mode appears once in that table, none of the three subsumes another.